# Decision guide: can this incident be called resolved?

Several items in the `incident-investigate` checklist, from Anthropic's claude-tag-oncall plugin, bear on whether a problem is really over. Find the situation that matches.

**The failed job passed when it was re-run, and nothing else changed.** Do not close it. The checklist treats a successful retry as evidence rather than a fix. Whatever caused the failure, such as a race or a blip in a dependency, is still there and will return. Report the issue as unresolved and note the retry.

**An end-to-end check came back green.** Ask where that check enters the pipeline. It proves only the path it actually travels, and a check that injects its input downstream of the failing component has never exercised that component. Verify the fix through the same entry point that real traffic uses before accepting "verified".

**Someone changed the config by hand.** Treat the change as temporary, because it only buys time until the next apply by deployment automation. If a hand-applied change vanished within hours, the usual reason is that automation re-applied its template over it. The lasting fix has to land in that template.

**The monitor is still red.** The condition may have ended already. A monitor evaluates over a window, and one with a 15-minute window can show red ten minutes after a two-minute blip finished. Read the raw series at native resolution and state the real duration.

**The signal had recovered before the investigation began.** Say so at once, then decide whether the event still needs an explanation.